Worried about missing people, a developer at a telecom with a large Claude Enterprise workforce starts writing a loop to request batch after batch of employee caps, and wonders whether a huge number in the request would fetch everyone at once.

Neither is necessary with the Spend Limits API through the SDK or the `ant` CLI. Both fetch further pages on their own as the results are iterated. The `limit` parameter sets the page size, not the total returned. In Python:

```python
client = anthropic.Anthropic()

effective_limits = client.beta.organization.spend_limits.effective.list(limit=20)

for effective_limit in effective_limits:
    print(effective_limit.period_to_date_spend)
```

This loop continues past the twentieth row and covers every member, 20 per page. Code that wants only a handful of rows must stop iterating itself. The client reads an Enterprise Admin API key with `read:spend_limits` from `ANTHROPIC_API_KEY`.